**To never lose thinking blocks, should I put a huge number in `thinking_turns`, or write `"value": "all"`?**

There is a dedicated form for this. In the `clear_thinking_20251015` edit of Claude API context editing (beta), you retain every thinking block by setting `keep` itself to the string `"all"`, with no `thinking_turns` object around it. This setting also maximizes prompt cache hits, because thinking blocks that are kept leave the cache valid. In Python:

```python
response = client.beta.messages.create(
    model="claude-opus-5-6",
    max_tokens=16000,
    messages=[{"role": "user", "content": "Hello"}],
    betas=["context-management-2025-06-27"],
    context_management={
        "edits": [{"type": "clear_thinking_20251015", "keep": "all"}]
    },
)
```

The object form, `{"type": "thinking_turns", "value": N}`, is for retaining the last N assistant turns, where N is greater than 0.